A headline metric that looks unchanged might be concealing two opposite movements, with one user segment growing while another shrinks. Splitting the aggregate into segments frequently exposes important differences of this kind that the total covers up. The observation is one of the tips in the metrics-review skill, which belongs to the product-management plugin published by Anthropic.